**The Adobe for creativity connector and Claude Design**

The Adobe for creativity connector, by Adobe's account, lets anyone start a concept in Claude and take social posts, presentations, flyers and more "from draft to done in Adobe Express." Adobe described a second path for marketers. They can turn an idea from Claude Design into a personalized, on-brand website or email campaign, ready to deliver to customers, by using Adobe Experience Manager and Adobe Journey Optimizer.